**I'm debugging my streaming handler and want to see a message's individual deltas in the Console. What do I need to do?**

Have the session viewer open while the message streams. In the Claude Console, the Inspector's **Events** tab offers a **Deltas** view for a Claude Managed Agents (beta) message that streamed while the page was open, and it shows that message's event deltas.

So the order of steps matters: open the session first, let the agent produce the message with the page open, then find the message in the Events tab. That tab lists every raw event on the current thread in server order and shows an event's JSON when you select it. You need a Developer or Admin role to use the viewer.